**Rendering `text` and `thinking` blocks from Claude Opus 5.6**

`text` blocks and non-empty `thinking` blocks together make up what an interface shows when a Messages API request to Claude Opus 5.6 asks for summaries through the `display` field of `thinking`. Render them in the order they arrive. The summaries are not the model's original wording, so their only use should be display. Another available approach is to prompt Claude Opus 5.6 for progress updates.